**After resuming a paused turn, I got `stop_reason: "tool_use"`, but that response has no `tool_use` block. What do I run?**

Look at the earlier responses. With the Resumable Messages beta on the Claude API (header `resumption-2026-10-08`), one turn can span several responses, and the last might hold no `tool_use` block. When `stop_reason` is `tool_use`, gather the client tool calls from every response of the turn and run them, apart from skipped calls.

Next, add a new `user` message with one `tool_result` for each call you ran. On that request, keep `resumption` enabled but omit the token:

```json
"resumption": { "type": "enabled" }
```

A loop that reads tool calls from only the latest response would miss calls completed before a pause.